Several teammates can change the same Claude doc, deck or design simultaneously and watch one another's edits appear live. Sheets and whiteboards, both in beta on paid plans, allow this too. The person who created the artifact isn't the only one who can direct Claude afterward: a teammate can also ask for a change, and Claude will make it. Both abilities depend on having edit access to the shared artifact.